An IT operations lead at a logistics company manages several hundred laptops and has started to wonder what the AI agents on them are actually doing. She already works in Claude most of the day and would rather not open yet another console to find out.

The Claude marketplace on claude.com lists a plugin called Origin that addresses this question. Its tagline reads "See what AI agents are doing across your endpoint fleet." An endpoint fleet here means the set of devices an organization manages. The listing says Origin lets users see that agent activity without leaving Claude, which is the part that matters for her workflow. To get it, she would go to the Origin page in the marketplace and use the "Add to Claude" button there.